A starter rubric in Claude Managed Agents (beta) should contain 5-10 concrete criteria spread over the artifact's format, its required content and its quality floor. It is drafted from the task description, commented for tuning and passed as the `rubric` of a `user.define_outcome` event. A Python example:

```python
# Starter rubric: tune these criteria
RUBRIC_MD = """
- Output is a single .xlsx file
- Inputs and calculations are on separate sheets
- Revenue projections use 5 years of historical data
- The discount rate is stated
- No cell shows a formula error
"""
rubric = {"type": "text", "content": RUBRIC_MD}
```